A finance analyst has been asked why two engineering teams that consumed similar volumes ended up with very different bills. One explanation is the model each team used. The Claude Code ROI guide in the `anthropics/claude-code-monitoring-guide` repository listed these API prices per million tokens, with input tokens first and output tokens second:

- Haiku 3.5: $0.80/$4.00, described as the fastest and cheapest
- Sonnet 4: $3.00/$15.00, described as balanced performance
- Opus 4: $15.00/$75.00, described as the most capable

At those listed prices, Opus 4 cost five times as much as Sonnet 4 per token. If the company sends Claude Code telemetry to Prometheus, a metrics system, the guide's query splits spending by model:

```promql
sum(claude_code_cost_usage_USD_total) by (model)
```